A 90-day trend chart at a dental practice group goes flat on the left side. The developer building it counts staff sessions on office computers, and the data stops about a month back. Sessions from the Claude add-ins are missing entirely.

The organization has HIPAA readiness enabled, which changes what the Claude Compliance API provides for local sessions, the ones users run on their machines or in Claude add-ins while signed in with a Claude Enterprise account. With that setting, local session data covers Cowork and Claude Code only, and it is stored for 30 days.

The developer limits the chart to those two products. For a longer view, a job reads the local session endpoints more often than every 30 days, using a Compliance Access Key with `read:compliance_user_data`, and saves the running counts.